When an Anthropic API key is already stored in the `ANTHROPIC_API_KEY` environment variable, Python code does not have to hand it to the SDK. The client picks up that variable by default, so `anthropic.Anthropic()` works with no `api_key` argument. Writing `api_key=os.getenv("ANTHROPIC_API_KEY")`, as the September 13, 2024 Claude Cookbook guide to Contextual Retrieval does, only spells out the default. These two Python lines are therefore equivalent:

```python
client = anthropic.Anthropic(api_key=os.getenv("ANTHROPIC_API_KEY"))
client = anthropic.Anthropic()
```